# Worked example: masking only the OAuth token in the `gh` hosts file

A developer on Linux wants Claude Code's sandboxed commands to parse `~/.config/gh/hosts.yml` without seeing the token in it. This entry in `~/.claude/settings.json` does that:

```json
{
  "sandbox": {
    "credentials": {
      "files": [
        {
          "path": "~/.config/gh/hosts.yml",
          "mode": "mask",
          "extract": "oauth_token:\\s*(\\S+)",
          "maskDuplicates": true,
          "onExtractNoMatch": "deny",
          "injectHosts": ["api.github.com"]
        }
      ]
    }
  }
}
```

**`extract`.** A bare `mask` entry swaps the whole file for a single sentinel, the placeholder that stands in for a secret. The regular expression narrows this to capture group 1 of each match, here the `oauth_token` value, and the rest stays parseable.

**`maskDuplicates`.** This Boolean defaults to `false`. Set to `true`, it also replaces verbatim copies of the masked value elsewhere in the file, such as a token pasted into a comment. Matching is on raw substrings, so it suits long, high-entropy secrets only. Claude Code consults it only when `extract` or `decode` is set.

**`onExtractNoMatch`.** Under the default, `"warn"`, a pattern that finds nothing leaves the real file readable inside the sandbox. `"deny"` makes the file unreadable, and `"error"` halts sandbox setup until the configuration is fixed. If filesystem isolation is disabled or a `sandbox.filesystem.allowRead` entry re-opens the path, the read block would not be enforced, so Claude Code treats `deny` as `error`.

**`injectHosts`.** The sandbox proxy substitutes the real token only on requests to `api.github.com`, whatever the port. That host must also be allowed by `sandbox.network.allowedDomains`. Omitting the field would let the real value go to any allowed host.

Substitution needs the proxy, so the developer also sets `sandbox.network.tlsTerminate`.